Chapter, category and subcategory structure, short and long descriptions, and HIPAA transaction validity flags are the data available when Claude works with ICD-10 codes through a connector. They are held in a database stored locally on the provider side, containing the 2026 ICD-10-CM and ICD-10-PCS code sets that CMS and CDC/NCHS publish. Claude's ICD-10 connector is the integration that accesses this database.